Someone looking for where the Model Context Protocol's (MCP) infrastructure work is coordinated can begin on MCP's Discord, in the Infrastructure Working Group discussion. Priorities, designs and ongoing work get reviewed in working sessions, which at first take place as needed, and meet.modelcontextprotocol.io is where meetings will be published. These arrangements belong to the MCP Infrastructure Working Group, to which the Working and Interest Groups governance rules apply.